**Q: We don't need tight control over every decision. What multi-agent setup fits?**

That depends on how loose the control can be, and Anthropic's "Building Effective AI Agents" guide distinguishes two levels. For moderate control requirements, such as customer support, content creation and data analysis, it suggests considering hierarchical multi-agent systems. In these, a supervisor agent can enforce business rules while specialist agents handle the complexity, which provides flexibility while retaining oversight.

For low control requirements, such as research, brainstorming and complex analysis, the guide says collaborative multi-agent systems become viable. When the goal is exploring possibilities or handling truly complex problems, it describes the unpredictability of collaborative agents as "a feature, not a bug."